**I'd like Claude Opus 5 to spend less time reasoning on easy tickets. Should I pick a token budget for its thinking?**

A manual token budget belongs to a different mode. Extended thinking, where you set `budget_tokens` yourself, is the mode on earlier models. Claude Opus 5 uses adaptive thinking instead: the model decides how much to think, and you steer that decision with the effort parameter.

On the Claude API, effort defaults to `high` for Claude Opus 5, so that is the level your easy tickets get if your requests leave the parameter unset. To change how much Claude Opus 5 reasons, adjust effort; the model then chooses the actual amount of thinking under that steer.